Beyond headline figures such as profit and loss, Claude's Xero plugin has tools named for accounting records and reference data. The chart of accounts corresponds to `get_chart_of_accounts`, bank account transactions to `get_bank_account_transactions`, tracking categories to `get_tracking_categories`, contacts to `get_contacts`, and a 1099 report summary to `get_1099_report_summary`. The plugin is listed in the Claude marketplace and connects to Xero with read-only access.